**Defense in depth for Claude API federation on AWS: anything beyond `subject_prefix`?**

Yes, pin the AWS account ID as well. A Workload Identity Federation rule, which controls which AWS identity tokens may be exchanged for Claude API access, can carry a `condition` written in CEL. Use it to match the `aws_account` field, which sits inside the token's `https://sts.amazonaws.com/` claim, against your account ID. The rule is then tied to that one AWS account. The point of the condition is to be a second check: if `subject_prefix` is ever misconfigured, the account test still applies. Treat it as an addition and keep the prefix narrow too, using the full role ARN `arn:aws:iam::<account>:role/<role-name>` without a trailing `*`.